**What can I pull out of a single caption message in the Zoom Video SDK for Windows? I want the text, who said it and when.**

All three are available. As documented in the partner-built Zoom plugin in anthropics/knowledge-work-plugins, a caption arrives as an `ILiveTranscriptionMessageInfo` object with these methods:

| Method | Return type | What it gives you |
|---|---|---|
| `getMessageContent()` | `const zchar_t*` | The transcribed text |
| `getSpeaker()` | `IZoomVideoSDKUser*` | The speaker's user object |
| `getTimeStamp()` | `unsigned long long` | The message timestamp |
| `getMessageType()` | `ZoomVideoSDKLiveTranscriptionOperationType` | Whether the result is interim or final |
| `getMessageID()` | `const zchar_t*` | A unique message ID |

To get the speaker's name, the plugin's example checks the pointer and then reads it:

```cpp
IZoomVideoSDKUser* speaker = info->getSpeaker();
if (speaker) {
    msg.speakerName = speaker->getUserName();
}
```